Tool use examples, supplied in the `input_examples` field to show Claude how to call a tool, are supported on two kinds of tools in the Claude API: user-defined tools and Anthropic-defined client tools. They do not work on server tools. The computer use toolset and the browser use toolset are excluded as well.